**When dropping problem files isn't enough to move a Claude Design project**

Leaving out unmovable files sometimes still doesn't let a standalone Claude Design project move to Claude. In that case, click "See what's in the way" to get a list of obstacles, correct each one, and then click "Check again." You'll know you're in this situation from the banner at the top of the project, which reads "This project can't move yet."